"Bring what you can" is one of the two options that appear after a person selects "Use your organization only" during a voluntary migration of a personal Claude account (Free, Pro, Max, or Ultra) to a Team or Enterprise organization. It transfers the content that is eligible to move into the organization's workspace. Clicking "Move now" makes the move irreversible. The personal account then closes and is deleted, together with whatever remains in it, under Anthropic's data retention practices. The other option on that screen is "Start fresh."